**Q: I saw a headline saying NRI halved its document review time with Claude. Is that right, or is it an exaggeration?**

The figure matches what Anthropic's case study reports. Nomura Research Institute's (NRI) Claude-powered document review system, built in Amazon Bedrock, cut review times by 50%. The number applies to complex Japanese business documents containing specialized terminology, so it describes that type of review work. Anthropic's case study adds that the faster reviews created more time for customer engagement. NRI's client reported significant savings in work hours and said it plans to expand the system to more departments.